**Q: I'm treating every auto mode denial in Claude Code as a dangerous action caught. Should `no_verdict` and `unavailable` go in that bucket?**

Keep them separate. Both are values of `classifier_verdict` on the `claude_code.tool_decision` OpenTelemetry event (Claude Code v2.1.301 or later), and both explain a denial that happened without a verdict from the auto mode classifier.

`"no_verdict"` means the check ran but gave no usable verdict, so Claude Code denied the call. That denial doesn't mean the classifier found the call unsafe. `"unavailable"` means the request to the classifier failed, for example on a rate limit, timeout or connection error, and the call was denied as a result. With server-side classifier review, `"unavailable"` also marks a call denied because the server returned no safety verdict.